HCLTech's Anthropic Center of Excellence was given three jobs in Anthropic's partnership announcement of October 21, 2026. The Center would train client workforces. It would help engineering teams adopt AI-native practices. It would also build the organizational controls for running agents safely at scale. The Center was paired with a dedicated Anthropic Business Unit at HCLTech.